**A thread resumes with calls still unanswered**

Answering just one of several pending calls can restart an idle thread. So can a message that is accepted, a message originating within the session, or an update that takes away the tool of a pending call. After such a restart the thread may return to idle without the agent saying anything. These are the early routes from `requires_action` to `running` under async tools in Claude Managed Agents (beta). Answering the final pending call makes the same transition.